An Inference hooks configuration in Claude Enterprise can end up sending no member's requests to the AI security server. This happens when none of the members set to **Custom roles** holds a role you selected. Broad roles don't fill the gap: a custom role whose **Capability access** is **All generally available** or **All capabilities** must be picked explicitly before it counts. Both rules apply while **Inspect** is on **Only selected roles**.